Function hooks in Claude Code give every plugin a say on every event, in chain order. The chain is arranged in tiers: plugins that a person installs sit in the user tier, which lies beneath the organization's prepend tier and above its append tier. Before function hooks, some of what an organization sets, such as its classic hooks, managed CLAUDE.md, settings and MCP allowlist, was never within reach of a person's plugin. The sec-default mod, a plugin shipped inside Claude Code, exists to keep those things out of the user tier's reach.